**I assumed Claude Code always asks before it runs an MCP server from a repo's `.mcp.json`. Is that true for `claude -p` as well?**

No, `claude -p` is the exception. In an interactive session, the first time you start Claude Code in a repository with a project-scope MCP server (one saved in `.mcp.json`), you're asked to approve it. Normally the server stays off in interactive sessions until you do, and `claude mcp list` shows it as `⏸ Pending approval` in the meantime. Running `claude -p` with a single prompt bypasses that step, and project MCP servers start immediately. Since each entry in `.mcp.json` is a command that runs on your computer, read the file before using `-p` in the repository.